**Callbacks kept in a Set are refused**

Tomás maintains a code-review bot and keeps the callbacks that run before each tool call in a JavaScript Set, so that none is registered twice. After an upgrade, his configuration is refused.

The cause is a breaking change in version 0.3.327 of the Claude Agent SDK for TypeScript. Hooks are callbacks attached to events such as `PreToolUse`, and that release changed hook options to require arrays in two places: a hook event's value and a matcher's `hooks`. A Set, a generator, a plain object, `true` or a number began to be refused.

Tomás can keep the Set in his own code and convert it to an array when he builds the matcher:

```ts
const matcher = { hooks: [...reviewCallbacks] };
```

The value that he gives for the event must be an array as well.